A cloud account link in Anthropic's Verification Portal ties an AWS account or Google Cloud project to the organization that creates a platform's user profiles, the records identifying end customers on Claude Platform. The platform can't unlink the account or project on its own. Linking can also end access that Anthropic previously gave it, such as a data retention exemption. When the account or project already has access of its own, ask the Anthropic account team before linking.